**Glossary: terms an Idira SWA workload meets on the way to the Claude API**

These entries apply to Workload Identity Federation (WIF) with Secure Workload Access (SWA), the SPIFFE implementation in Secrets Manager from Idira (formerly CyberArk).

**JWT-SVID.** A short-lived JSON Web Token that SWA issues to carry the workload's SPIFFE ID. The workload exchanges it for an Anthropic access token.

**Token file.** The file in which spiffe-helper keeps a current JWT-SVID. The Anthropic SDK locates it through `ANTHROPIC_IDENTITY_TOKEN_FILE`, set to `/run/swa-agent/anthropic/token`, and reads it again whenever a new access token is needed.

**Token provider.** A function handed to the SDK that asks the SWA Agent for the JWT-SVID, so the token stays in memory and no file is involved. It relies on a third-party SPIFFE library, and not every language offers it.

**SWA Agent socket.** The endpoint that a token provider connects to, named by `SPIFFE_ENDPOINT_SOCKET`. A virtual machine or bare-metal host uses `unix:///run/swa-agent/api.sock`, which differs from the Kubernetes path. Few processes should be able to reach the socket: one that can fetch the workload's JWT-SVID can call the Claude API as that workload.

**ID variables.** `ANTHROPIC_FEDERATION_RULE_ID` holds the federation rule's ID, `ANTHROPIC_ORGANIZATION_ID` the organization's, `ANTHROPIC_SERVICE_ACCOUNT_ID` the Anthropic service account's, and `ANTHROPIC_WORKSPACE_ID` the workspace's. Once these four and the token file variable are set, `anthropic.Anthropic()` in the Python SDK is called with no arguments.

**`token_lifetime_seconds`.** A field on the federation rule that limits how long the Anthropic access token lasts, for example `600`. It is separate from the trust domain's `jwt.token_ttl`, which governs the JWT-SVID.